**Q: Looking at older Claude Enterprise Analytics API data, I see chats in Chat and Cowork unified counted as sessions on later days too. Will those numbers be restated under the newer definition?**

They won't. Until the session rule of November 20, 2026 reached a chat, the previous rule applied: the chat counted as a session after it moved into a Cowork cloud session, which is a sandbox where Claude runs code. It counted on later days as well, and uploading some types of files could cause the move.

The newer rule starts a session at Claude's first successful Bash command, file creation, or file edit on a UTC day and ends it with that day. Activity from before a chat switched rules was not recounted, so your older figures keep the previous definition.